**Short-lived registry tokens in a Claude Code marketplace**

Some registries generate a token on request, and that short-lived value is a poor fit for the `headers` field. Claude Code v2.1.238 and later can run a command instead and use the JSON object it prints as the headers for an archive download. The field that holds this command is `headersHelper`, accepted on a marketplace `url` source or on a plugin entry. An entry using it also needs `"strict": false`:

```json
{
  "name": "my-plugin",
  "strict": false,
  "source": {
    "source": "archive",
    "url": "https://registry.example.com/plugins/my-plugin-2.1.0.zip"
  },
  "headersHelper": "/opt/bin/mint-registry-token.sh"
}
```